Organization discovery, the Claude feature that lets people find and join a Team or Enterprise organization when signing up with a work email address, does not apply to organizations that use single sign-on (SSO). For those organizations, the provisioning settings already in place stay exactly as they are, and that includes any just-in-time provisioning. An organization with SSO that wants to use organization discovery has to turn SSO off before enabling it.